**Personal, workspace and service account keys at offboarding**

Three API key types on Claude Platform respond differently when a user is removed from an organization:

| Key type | After the user is removed |
| --- | --- |
| Personal key | Stops working |
| Workspace API key | Keeps working, except in the Claude Code workspace |
| Service account key | Keeps working unless its service account is archived |

The Claude Code workspace exception exists because each key there is bound to the member who created it, so removing that member ends the key. A service account is the non-human identity that a service account key acts as.